**Is it really a big deal if I quote the cheapest eval pass? I assumed the gap from the average would be a rounding error.**

The gap can be several percentage points. One measured migration of a Claude app on a frontier-hard eval (one where the search's starting model tier missed the quality floor at low effort) shows the size. Compared with the old-model baseline, the winning configuration looked 48% cheaper on its single cheapest selection pass. Averaged over fresh runs of the same configuration, it was 43% cheaper. That is five points of saving that came from picking the favorable end of a spread. Both readings were costed from the eval harness's own token ledger. Quote the fresh-run mean, and measure the equivalent gap on your own eval, since yours will differ.